Tanisha Menon runs the marketing for a small footwear brand. When she searches for information in Claude, she would like the results to include what people are posting online right now. She wonders whether something can be added to Claude for that.

The Claude marketplace on claude.com lists a plugin for this job, called LunarCrush. Its listing sums up the purpose in one line: "Add real-time social media data to your searches". That matches what Tanisha is after, since her gap is live social data in her searches.

To install it, she opens the LunarCrush page at https://claude.com/marketplace/plugins/lunarcrush and clicks the link labeled "Add to Claude". The link opens in a new tab.